**`Annotated[CallToolResult, Forecast]` as a tool return type**

`Annotated[CallToolResult, Forecast]` is a return annotation used on tools in the Python SDK for the Model Context Protocol (MCP), version 2.4.0 or higher. It tells the SDK two things. The first part says the tool constructs its own `CallToolResult`. The second part says the Pydantic model `Forecast` describes the structured content inside that result. The weather server's `get_forecast` tool is declared this way:

```python
async def get_forecast(
    latitude: Annotated[float, Field(ge=-90, le=90, description="Latitude of the location")],
    longitude: Annotated[float, Field(ge=-180, le=180, description="Longitude of the location")],
) -> Annotated[CallToolResult, Forecast]:
    """Get weather forecast for a location."""
```